**Q: I came across something called Aura while browsing the Claude marketplace. Is that a design or theming add-on? The name sounds like it.**

No, Aura has nothing to do with design or themes. It is a plugin on the Claude marketplace, found at claude.com/marketplace/plugins/aura, and its listing describes it with the line "Company intelligence & workforce analytics". In practice that means information about companies and the people they employ. According to the listing, Aura lets users look up companies in databases, follow employee headcount trends, see hiring and attrition rates, examine corporate structures and compare workforce metrics from one industry to another. The listing page carries an "Add to Claude" button.